**I'm new to this. I dropped reference.md and examples.md next to my SKILL.md in Claude Code. How does Claude know when to open them?**

You tell it in `SKILL.md`, the required main file of a Claude Code skill. Link to each supporting file and say what it contains, so Claude can tell what's inside and when loading it makes sense. A short section like this does the job:

```markdown
## Additional resources

- For complete API details, see [reference.md](reference.md)
- For usage examples, see [examples.md](examples.md)
```

Each line pairs a purpose with a link. Claude can then pull in the full API details or the usage examples at the moment a task needs them, while the rest of the time those files stay out of context.